**Q: I lead a small engineering team and I'm curious about process. How does Mid-Ohio Food Collective split work between Claude Tag and Claude Code, and what gates a merge?**

In Anthropic's case study, engineers brief Claude Tag in Slack. It then works through the codebase of FreshTrak, the Food Collective's pantry platform, opens a pull request, and takes the team through rounds of review before anything reaches the CI/CD pipeline. Claude Code is where engineers do the deeper work: larger refactors, migrations and multi-service changes. Three conditions gate every merge. A human engineer must approve it, the automated tests must pass, and the pull request must have had at least one round of Claude-assisted code review.